**Counting what context management removed in the beta Messages API**

I want to log how many tokens got cleared per request. Do both kinds of edit report the same numbers?

**Answer:** They share one field and differ in the other. In a beta Messages API response, each entry of `context_management.applied_edits` (the list of context management edits applied to the request) includes `cleared_input_tokens`, the number of input tokens that the edit cleared. A `clear_tool_uses_20250919` entry adds `cleared_tool_uses`, the count of tool uses removed. A `clear_thinking_20251015` entry adds `cleared_thinking_turns`, the count of thinking turns removed. With example values, the two shapes look like this:

```json
"applied_edits": [
  {
    "type": "clear_tool_uses_20250919",
    "cleared_input_tokens": 4200,
    "cleared_tool_uses": 3
  },
  {
    "type": "clear_thinking_20251015",
    "cleared_input_tokens": 1800,
    "cleared_thinking_turns": 2
  }
]
```

For token logging, read `cleared_input_tokens` from either type.